**The `cached` status on a remote MCP server in Claude Code**

In Claude Code v2.1.221 or later, a previously used remote MCP (Model Context Protocol) server that connects over HTTP or SSE can appear with the status `cached`. This happens when the MCP discovery cache is active. The cache defaults to off, although a gradual rollout may have enabled it for a given account. The environment variable `MCP_DISCOVERY_CACHE` makes the choice explicit, with `1` for on and `0` to keep it off.